"Would caching or streaming actually help us, and what could it break?" asks the lead of a small studio whose museum audio-guide app calls the Claude API. So far the team has been collecting tips from forum threads.

In the claude-api skill's `latency-optimize` workflow, each possible speed-up is called a lever, and a levers reference gives every one its own heading. An entry says what the lever is, when it suits, what it risks and which docs page to fetch. The workflow has Claude read the heading for the lever in question when it needs it.

The docs pointer matters because availability, parameters, headers, limits and prices can change. Those facts come from a page fetched in the current session, and a fetched page wins over the guide. Caching and streaming also get no exemption from testing: neither counts as a win until an eval and a measurement confirm it on this workload.